Person, Temporal and Exploratory are three of the seven query types in the search-strategy skill of Anthropic's enterprise-search plugin. For a Person query ("Who's working on X?"), the skill searches task assignments, message authors and document collaborators. A Temporal query ("When did X happen?") is searched with a broad date range, looking for timestamps. An Exploratory query ("What do we know about X?") gets a broad search across all sources, followed by a synthesis of the results.